Is a bulk re-marking run needed each time Anthropic changes its list of companies eligible for zero data retention (ZDR)? On Claude Platform it isn't. Say 200 end customers were marked against a list version that Anthropic later replaced or retired. All 200 user profiles keep what was written to them, with nothing to resend. The newer file is for customers who are still unmarked, while existing ZDR eligibility marks are unaffected by a new or retired list version.